Each comment in a batch should be checked, and the count of findings should follow what reasonably applies rather than a fixed quota. Anthropic's Python example of moderating multiple messages in one Claude API call puts both expectations into the prompt as short reminders: "Remember to analyze every message for a violation." and "Select any number of violations that reasonably apply." They appear at the end of the prompt, after the messages, the unsafe categories and the requested JSON format, under the heading "Important Notes".